At a small company in Łódź, the only in-house counsel fields whatever colleagues bring him. On Monday it is an employee's notice period, on Tuesday a lease of office space, and on Wednesday a customer complaint. He needs a first answer to each, and the subjects have little in common.

The Lawtern plugin for Claude includes `pytanie-prawne`, a skill whose name means "legal question". It answers legal questions under Polish or EU law. The fields named in the listing include civil, labor, real estate, inheritance, family, criminal and petty offenses, consumer, tax, administrative and data protection law, so his labor, real estate and consumer questions all fall inside its range. He treats the replies as information, because the Lawtern listing says that its answers are informational and do not constitute legal advice.